A support lead at a furniture retailer must tell a customer that an order will be late, and the same week help draft a launch announcement and a revised returns policy. He suspects one level of enthusiasm will not suit all three. In the Brand Voice plugin for Claude Cowork, by Tribe AI, energy is the tone dimension for enthusiasm, urgency or dynamism, and it has four levels. High uses active verbs and short sentences for product launches, cold outreach hooks and social media. Medium keeps a steady pace for discovery content, follow-ups and case studies. Warm is empathetic and supportive, for customer success, objection handling and bad news. Low is measured and deliberate, for legal language, policy docs and sensitive topics. His delay message is Warm, the launch High and the policy Low.